The Cost Basis Inventory report (`COST_BASIS_INVENTORY`) from TRES Finance has a short checklist in the playbook of the tres-report-analyzer skill, which ships in the TRES Finance plugin for Claude Code. Working from the raw_data tab, Claude is to count the inventory entries and break them down twice: by Is Taxable (taxable vs. non-taxable acquisitions) and by Is Internal Transfer. It also totals quantity and cost across all inventory and flags duplicate-looking entries, defined as the same TX Hash and the same asset with very close timestamps.